**A checksum mismatch that isn't corruption**

A game studio's asset pipeline has Claude generate PNG icons with the code execution tool. As an integrity test, Claude computes a checksum inside the sandboxed container, and the pipeline compares it with the downloaded copy. Every icon fails, though each looks correct.

The difference comes from signing. On the Claude API, supported image, video, and audio files produced in the sandbox carry C2PA Content Credentials when downloaded through the Files API. The credential is a signed manifest embedded in the metadata. It changes nothing visible, but it makes the file a few kilobytes larger.

As a result, both the size and the checksum of the download differ from those of the copy in the container. The studio should drop the comparison for signed formats such as PNG, and take any reference checksum from the downloaded file instead.